**Q: Hi, first time contributing to claude-agent-sdk-typescript! My workflow job calls Claude and needs to reach a new host. Where do I say which hosts it's allowed to talk to?**

The file you want is `.github/egress-firewall.yaml`, the network allow list of the anthropics/claude-agent-sdk-typescript repository. It lists the hosts that jobs calling Claude may reach, besides any that GitHub's firewall allows by default. Those jobs run on `ubuntu-24.04-firewall`, a GitHub-hosted runner that filters outbound network traffic. When you add a host, the repository's CLAUDE.md says to follow the header of `.github/egress-firewall.yaml`. Leave `mode: enforce` in place while you edit, and avoid naming a host with `*`, since the check in `.github/workflows/workflow-hardening.yml` fails on either problem.